**Memo to the finance partner: what our agent spending caps guarantee**

You asked what the budget setting on our Claude Managed Agents deployment (a beta feature) promises. Here is how to read it.

**It is enforced, and it is in dollars.** A session is one agent run. Its budget is a hard cap that the platform applies in US dollars, written in cents, against spend at public list rates. The request in flight when the cap is crossed still finishes, so a run can end a fraction over. The similarly named task budgets in the Messages API are a different thing: advisory token amounts that a model uses to pace itself within one agentic loop. The Messages API has no session budgets.

**It is per run.** Our deployment holds this setting:

```json
{
  "budget": {
    "type": "limit",
    "max_list_cost": { "amount": "2000", "currency": "USD" }
  }
}
```

Each session the deployment starts receives its own copy of that $20 cap. Thirty runs mean thirty separate caps, or about $600 of possible spend. The setting places no bound on the deployment's cumulative total.

**Changes look forward.** The object above has the same shape for sessions and deployments, and we can supply it when creating a deployment or when updating one. If you ask us to cut the cap to $10 (`"1000"`), runs that start afterward get $10 and runs in progress keep $20.

**A running session can be adjusted separately, within a limit.** We can update its own cap up or down, provided the new figure is above what it has already consumed. For a run that has spent $12, a $10 or $12 cap is rejected with status 400.